Claude Code 2.1.347 and later warns a developer during the last 7 days before the end date of their sign-in to an Enterprise Admin Console organization. In interactive terminal sessions, the start screen shows a warning such as `Your organization sign-in expires in 3 days`. With `claude -p` and text output, Claude Code prints a line to stderr that begins `Warning: your organization sign-in expires`. The VS Code chat tab doesn't show the warning.